Creating a customer's user profile and marking it eligible for Enterprise Frontier Safeguards (EFS) can be two Claude API requests in sequence or a single combined request. A platform needs no EFS-specific marking call, and no EFS-specific calls to download the eligibility list either. Both operations use the same requests as zero data retention (ZDR).